**When the typical range is too wide**

The usual text figure for a PDF page sent to Claude spans a factor of two, from 1,500 up to 3,000 tokens depending on content density. Across a long catalog, that gap leaves a lot of uncertainty about cost. A developer who wants an estimate tied to one particular file does not have to rely on the range: the Claude API's token counting feature can be applied to that PDF.